A car-rental fleet assistant crashes with a missing-key error on some clicks. Its Python handler always looks for two numbers, yet certain requests from `claude-fable-5-2` name an element instead.

In the browser use tool (`browser_toolset_20260801`) on the Claude API, members that act on a location take a `target` object with two possible shapes. A `CoordinateTarget` has `"type": "coordinate"` plus integer `x` and `y` in viewport pixels. A `RefTarget` has `"type": "ref"` plus `ref`, as in `{"type": "ref", "ref": "ref_2"}`, and points to an element that `read_page` or `find` returned. The handler branches on `type`; this stub shows the dispatch:

```python
def click(target):
    if target["type"] == "ref":
        return f"clicked {target['ref']}"
    return f"clicked at ({target['x']}, {target['y']})"
```

A real executor performs the click in its own browser at those two points, since nothing runs on Anthropic's side.